**Steps 6 to 8 in order: how the initiating-coverage skill moves from balance sheet to scenarios**

Task 2 (Financial Modeling) of the initiating-coverage skill is a numbered workflow for building an Excel model of a company. The skill is found in the equity-research plugin of anthropics/financial-services, Anthropic's GitHub repository of financial-services agents, skills and data connectors. The income statement is built in Step 4 and the cash flow statement in Step 5. Three build steps follow before the quality check in Step 9.

**Step 6, Balance Sheet.** Claude is told to create a full balance sheet of 35-45 line items. The template spans 2021A-2024A as actual years and 2025E-2029E as estimates. Its final row is a Balance Check, which requires Total Assets to equal Total Liabilities + Equity in every year. Any imbalance is to be flagged in red.

**Step 7, DCF Inputs.** The historical columns drop away here, and the template keeps only the five projection years, 2025E-2029E. The tab gathers inputs for a discounted cash flow (DCF) valuation, and the valuation itself takes place in Task 3.

**Step 8, Scenarios.** Claude creates Bull, Base and Bear cases, each with different assumptions. The tab combines a scenario assumptions table, a scenario output table and a written rationale. That rationale covers optimistic but achievable assumptions for the bull case, the most likely scenario for the base case, and downside risks and triggers for the bear case.

The repository's README states that its agents draft analyst work product for review by a qualified professional, and that nothing in the repository constitutes investment, legal, tax or accounting advice.